No stored settings, and behavior taken from the workspace: that describes a Slack channel that hasn't been set up for Claude Tag. An auditor recognizes this state by omission, because List Slack Channels leaves such a channel out of its results. To learn what the channel follows, read its workspace with inherited values, for example by calling List Slack Workspaces with `include_inherited` set to `true`. These calls belong to the Claude Tag API, a beta that only Claude Enterprise organizations can use.